**Closing the books on December 2026. What's the Python SDK call for cost per `cost_code`, chats and sessions included, and how do I pull fields off each row?**

Set `ANTHROPIC_API_KEY` to your Analytics API key, then query the Usage and Cost Analytics API, grouped by `tags.claude_apps[cost_code]`:

```python
import anthropic

client = anthropic.Anthropic()

rows = client.beta.organization.analytics.cost.list(
    starting_at="2026-12-01T00:00:00Z",
    ending_at="2027-01-01T00:00:00Z",
    group_by=["tags.claude_apps[cost_code]"],
    limit=1000,
)

for row in rows:
    value = (row.group.tags or {}).get("claude_apps", {}).get("cost_code")
    print(f"{value}: {row.cost.amount} cents")
```

The expression on `row.group.tags` gives the tag value, and `row.cost.amount` gives the cost in cents. The totals span projects, chats, and sessions. If your tag key differs, replace `cost_code` in both places and leave `claude_apps` alone. These reports are in beta for eligible Claude Enterprise organizations.